In the config file of a customer-survey analysis tool sits a setting chosen months ago for an earlier Claude model: how hard the model should think on each job. The developer has just moved the tool to Claude Opus 5 and copied that value across unchanged.

That setting is the effort parameter, and when effort defaults are carried over from a prior model to Claude Opus 5, the right move is to re-run an effort sweep on your own evals. A sweep means running the same test set at different effort levels and comparing results. The developer starts from the Claude Opus 5 default, `high`, and also tries `low` and `medium`, which produce strong quality at a fraction of the tokens and latency. If survey summaries hold their quality at a lower level, the tool can run there.